**Picking the right `undici` before the first proxied call**

A veterinary clinic's appointment-reminder service drafts its messages with Claude and runs on Node.js 24. The host lets traffic out only through a forwarding server, which the developer simulates locally on port 8888. She is about to install a helper package without naming a version.

The version matters. On Node.js, the Anthropic TypeScript SDK is pointed at a proxy with `ProxyAgent`, a class from the `undici` package, passed as `dispatcher` in `fetchOptions`. The SDK relies on the built-in `fetch`, and on Node.js 22 and 24 that `fetch` doesn't work with the `ProxyAgent` in `undici` 8. She should ask for version 7 explicitly:

```bash
npm install undici@7
```

```typescript
import * as undici from "undici";

const proxyAgent = new undici.ProxyAgent("http://localhost:8888");
const client = new Anthropic({
  fetchOptions: {
    dispatcher: proxyAgent
  }
});
```